**Schema edits that invalidate existing Terraform configurations**

Turning the attribute `x = {}` into the block `x {}` makes existing configurations invalid, as does changing a string to a number, a list to a set, or one object to a list. The same goes for removing or renaming a resource type, data source, argument or attribute without a deprecation, making something optional required, adding a required item, demanding that a value be known at plan time, or removing, retyping or making unreadable a computed or data source attribute that others reference. The Anthropic Terraform provider's REVIEW.md files all of these under "the configuration is no longer valid".